A research software engineer named Hana wants to retire an option from her lab's Claude Code shortcut without surprising anyone. She also has two unfixed bugs that students keep rediscovering.

Both fit in the version comment that the command-development skill of the plugin-dev plugin shows for slash command files. In its sample, a deprecation warning states three things: the version in which the flag was deprecated, the version in which it will be removed, and what to use instead. Known issues are listed by issue number, each with a workaround or a planned fix:

```markdown
DEPRECATION WARNINGS:
  - The --legacy-mode flag is deprecated as of v2.1.0
  - Will be removed in v3.0.0 (estimated 2025-06-01)
  - Use --modern-mode instead

KNOWN ISSUES:
  - #123: Slow performance with large files (workaround: use --stream flag)
  - #456: Special characters in Windows (fix planned for v2.2.0)
```

The flags, dates and issue numbers are illustrations, so Hana substitutes her own.